While Claude handles review comments on her pull request, Ingrid, a firmware developer, begins experimenting in a driver file in the same folder and leaves it uncommitted. She assumes that her scratch edits are invisible to Claude, and she also fears that a stray reset could wipe them.

During a Claude Code watch, Claude's ongoing work on a pull request after `/ship`'s review or `/steward`, the checkout is shared. Claude can edit a file that Ingrid is working on, and it can commit that file with her unfinished work in it.

There is a limit on the commands involved. When Claude acts without a message from her, Claude Code refuses these from Claude:

- `git stash`
- `git reset`
- `git checkout`
- `git add -A`
- `git commit -a`

The list doesn't prevent edits or commits to an individual file, so new work belongs in another folder, such as a second clone.